A nightly Python job at a small leasing agency reads a field out of each Claude summary. Its maintainer, Dana, worries that one summary without the expected tag would crash the run and leave no clue about what was actually parsed.

The Claude Cookbook's summarization example checks the result before using it. In it, `sublease_summary` is Claude's XML-tagged reply from the Claude API, and `parse_sections_regex` is the guide's function that turns those tags into a dictionary keyed by tag name:

```python
parsed_sections = parse_sections_regex(sublease_summary)

if isinstance(parsed_sections, dict) and "parties involved" in parsed_sections:
    print("Parties involved:")
    for item in parsed_sections["parties involved"]:
        print(f"- {item}")
else:
    print("Error: Parsing failed or 'parties involved' section not found.")
    print("Parsed result:", parsed_sections)
```

The condition confirms both the type and the expected key. When either test fails, Dana sees an error message followed by whatever was parsed.